A consultant improving a brewery's tasting-note writer asks what format the results page expects, assuming he has to write a conversion step between the eval run and the visuals.

No such step exists in a `/claude-api hillclimb` run, the claude-api skill's loop of editing a Claude app and re-scoring it on a fixed eval. The report builder reads the files the round has just written under `.claude/hillclimb/<flow>/`:

- `summary.json`
- `results.jsonl`
- `traces/`
- `change.*`

Nothing extra has to be produced for the report. The consultant lets the eval runner exit, then runs the builder with `node` or `bun` on the flow directory: `build-report.mjs` when it is on disk, `build-report-lite.mjs` otherwise. A conversion layer enters the picture only for a run directory of a different shape, which takes a small adapter and requires the full viewer.